**No advance signal that a thread will take a late result**

Can an application tell ahead of time that a Claude Messages API message thread refuses late results from async tool calls? Some threads refuse them entirely, and the only indication is the error itself. Even a thread that answered a moment ago can fail when a continue request, one that follows the thread's first request, sends a result. Code that delivers late results should therefore expect, on each delivery, a 404 error whose code is `thread_not_found`.